`ZOOM_ORIGIN` is the constant that the partner-built Zoom plugin's Smart Embed postMessage Bridge Pattern example uses as the target origin for every command sent to Zoom Phone Smart Embed. Its value is `'https://applications.zoom.us'`. The host page looks up the embedded phone iframe by its id and posts messages to that iframe's `contentWindow`, passing `ZOOM_ORIGIN` as the second argument.

```javascript
const ZOOM_ORIGIN = 'https://applications.zoom.us';
const iframe = document.querySelector('#zoom-embeddable-phone-iframe');

function initSmartEmbed(config) {
  iframe?.contentWindow?.postMessage({
    type: 'zp-init-config',
    data: config,
  }, ZOOM_ORIGIN);
}
```